# Alert Routing Policy for Workflow Run Failures

This policy covers Claude Managed Agents (beta). A workflow is a program that an agent writes to run other agents in session threads, and a run executes it. The run's outcome is the `result` on `workflow_run.status_ended`.

| Error type | Cause | Alert label |
| --- | --- | --- |
| `timeout_error` | The run reached its lifetime limit. | lifetime |
| `thread_limit_error` | The run exceeded the limit on the agents that a workflow starts. | agent count |
| `unknown_error` | The run exceeded another server limit on workflows, or the server couldn't continue it. | server |
| `program_error` | The workflow's code failed, it broke a workflow rule that isn't a limit, or a thread failed or couldn't be created and the workflow let that end the run. | workflow |

**Rule 1: one alert per failed run.** A run that ends in `error` first sends `workflow_run.error` with the same error. Write its `type` and `message` to the log, since the message is safe to log, and raise the alert only at `workflow_run.status_ended`. The earlier event isn't the run's end.

**Rule 2: refused starts alert immediately.** When `workflow_run.error` has a `null` `workflow_run_id`, no run was created, so there is nothing to keep tracking. No other `workflow_run.*` event has an empty ID. The empty value is `None` in Python and Rust, `nil` in Ruby, `Optional.empty()` in Java and `""` in Go.

**Rule 3: `completed` doesn't close the audit.** `{"type": "completed"}` means only that the workflow finished running. A thread failure, or a thread that couldn't be created, can sit behind it. The audit job reads the events of each of the run's threads and alerts on failed work that it finds.